# Briefing: credentials for the Claude Managed Agents cookbooks

The notebooks in the `managed_agents` directory of anthropics/claude-cookbooks demonstrate Claude Managed Agents, Anthropic's hosted runtime for stateful agents that use tools. Each notebook handles its own dependency installation and asks for any credentials it requires. `ANTHROPIC_API_KEY` is the baseline, and a few notebooks need more.

| Variable | Where it applies | Status | What suffices or what it does |
| --- | --- | --- | --- |
| `GITHUB_TOKEN` | The orchestrate-to-PR sidebar in `CMA_orchestrate_issue_to_pr.ipynb` | Needed | A fine-grained personal access token (PAT) with public-repo read |
| `GITHUB_TOKEN` | The vault-backed MCP example in `CMA_operate_in_production.ipynb` | Needed | The same kind of PAT |
| `GITHUB_TOKEN` | `CMA_use_skills_from_a_repo.ipynb` | Needed | The same kind of PAT |
| `MONGO_URI` | `CMA_with_mongodb_atlas.ipynb` | Needed | A MongoDB Atlas SRV connection string; an M0 free cluster works |
| `MDB_ATLAS_API_KEY` or `VOYAGE_API_KEY` | `CMA_with_mongodb_atlas.ipynb` | Optional | Enables only the live-embedding and reranker paths |

The GitHub requirement has a different scope in each of its three rows. In the first two notebooks it is attached to one part, a sidebar and an example respectively, while the skills notebook is listed as a whole.

The MongoDB cookbook has two tiers of credentials. Its connection string is required alongside the Anthropic key. The provider key, which can be either `MDB_ATLAS_API_KEY` or `VOYAGE_API_KEY`, can be left unset, since its only effect is to turn on live embedding and reranking.